A team whose workloads already receive SPIFFE JWT-SVIDs, whether from SPIRE, Idira Secure Workload Access, or any other conformant issuer, holds an identity token usable for Claude API access. The same goes for an Okta service application using the client-credentials flow, a self-managed or on-premise Kubernetes cluster with projected service-account tokens, and a GitHub Actions CI workflow with the Actions OIDC token. Each JWT is traded for a short-lived Anthropic access token by Workload Identity Federation.